**Do cached thinking blocks drop out of my token counts?**

*I'm building a cost model for a Claude API agent that uses thinking and prompt caching. My spreadsheet ignores earlier reasoning once it's cached, since I assumed it no longer counts as input. Reasonable?*

That spreadsheet will undercount. Thinking blocks, the content holding Claude's reasoning from earlier assistant turns, count as input tokens in your usage metrics when they are read from the cache. Include them in both your cost calculation and your token budget.

This comes up often in tool use. You pass thinking blocks back with a tool result, they get cached with the rest of the request content, and later requests read them. To base estimates on measured input, add `cache_read_input_tokens`, `cache_creation_input_tokens` and `input_tokens` from the response's `usage`.